**Since switching from Claude Opus 5.5 to Claude Opus 5.6, my tool loop sometimes gets a 400. I add a short text note next to my tool results. Related?**

It could well be. Look at whether the failing requests follow a response in which the model called a server tool and a client tool together. Claude Opus 5.6 makes these combined calls more frequently than Claude Opus 5.5, so a loop that rarely met the case before can meet it more often now.

Your reply to such a response must consist of `tool_result` blocks and nothing else. Any other content, including your text note, makes the request return a 400 error. Remove the note from those replies.